**Self-test: Claude Managed Agents in the Claude Console and the Python SDK**

These questions cover the beta agent builder in the Claude Console, a visual interface for configuring agents. Answers follow each question.

**1. The builder's Tools field extends an agent's capabilities from two sources. Name them.**

A pre-built agent toolset and MCP tools.

**2. A developer has rewritten a system prompt and changed the tool selection. What is the quickest way to see whether the agent now behaves as expected?**

Use the inline session runner in Console. After configuring the agent, the developer starts a test session directly, sends messages and watches the event stream, all without navigating away from the page.

**3. In the Python call below, `client` is the SDK client. Which values were copied from Console?**

```python
session = client.beta.sessions.create(
    agent="agent_01J8XkN5uT3vHpLqRfWdY2",
    environment_id="env_01K2mPsT7hNwR4jXuLvCqD8",
    title="My first session",
)
```

The first two. The `agent` argument holds the agent ID and the `environment_id` argument holds the environment ID. The third argument gives the session the title "My first session".

**4. Which method creates the session in that call, and under which namespace?**

The method is `sessions.create`, reached through `client.beta`.

**5. True or false: some Managed Agents sub-features are HIPAA eligible even though others are not.**

False. Managed Agents is not eligible for HIPAA, and the ruling extends to every sub-feature. The applicable endpoints are `/v1/agents`, `/v1/sessions` and `/v1/environments`.